**Causes of a failed user profile ID check**

A failed user profile ID check returns `400` with type `invalid_request_error` on the Claude API, Claude Platform on AWS, Claude Models on Google Cloud (Anthropic managed) and Microsoft Foundry deployments hosted on Anthropic. The ID is the `uprof_` value naming an end customer. Known causes include:

* a malformed ID;
* outside Foundry, a request coming from a different organization than the user profile;
* on a Foundry deployment hosted on Anthropic, a Foundry resource held by an organization that isn't linked to the one that created the user profile.

The check can fail in other cases too.